A large share of claims disputes arriving at Curative already appeared to be agent-written as of November 2026. The insurer, which uses its Claude-based agent Gwen to sign provider contracts, is led by a chief executive who expects providers to have agents too and hopes they will use them for contract negotiation. His reasoning is that each deal has a "clearing price," and that finding it faster lets everybody "get on with providing care." That expectation and hope come from Curative CEO Fred Turner.